**Worked Example: Reporting a Liability Cap with /review-contract**

Consider a hypothetical customer that uses the /review-contract skill from Anthropic's Legal Productivity Plugin to review a vendor agreement. The customer has configured a playbook, its set of standard negotiating positions, and the playbook calls for a liability cap of 12 months of fees. The contract offers 6 months.

The report opens with a Contract Review Summary:

```
**Document**: [contract name/identifier]
**Parties**: [party names and roles]
**Your Side**: [vendor/customer/etc.]
**Deadline**: [if provided]
**Review Basis**: [Playbook / Generic Standards]
```

Here Your Side reads customer. Review Basis reads Playbook, because the organization's own positions were the yardstick and Generic Standards were not. A deadline appears if the user supplied one.

Each major clause is then reported in this block:

```
### [Clause Category] -- [GREEN/YELLOW/RED]
**Contract says**: [summary of the provision]
**Playbook position**: [your standard]
**Deviation**: [description of gap]
**Business impact**: [what this means practically]
**Redline suggestion**: [specific language, if YELLOW or RED]
```

The skill lists a 6-month cap against a 12-month standard as an example of YELLOW, meaning below standard but negotiable. Contract says would summarize the 6-month cap, Playbook position would state 12 months, and Deviation would describe the gap. Business impact would explain the practical meaning. Because the label is YELLOW, the block carries a redline suggestion with specific language. A RED clause would also carry one, while a GREEN clause would not.

Whatever the labels turn out to be, the skill tells Claude always to remind the user that qualified legal counsel should review the analysis before anyone relies on it for legal decisions.